**What exact request gets an Entra token from an AKS pod?**

*Python, no Azure library. I need the Entra token for Claude API federation with Entra Workload Identity.*

POST form data to your tenant's v2.0 token endpoint, using the Kubernetes-projected token file as the client assertion, then read `access_token` from the JSON response:

```python
import os
from pathlib import Path

import requests


def fetch_entra_token_via_federation() -> str:
    federated_token = Path(os.environ["AZURE_FEDERATED_TOKEN_FILE"]).read_text()
    response = requests.post(
        f"https://login.microsoftonline.com/{os.environ['AZURE_TENANT_ID']}/oauth2/v2.0/token",
        data={
            "client_id": os.environ["AZURE_CLIENT_ID"],
            "grant_type": "client_credentials",
            "scope": "api://<APP_ID>/.default",
            "client_assertion_type": "urn:ietf:params:oauth:client-assertion-type:jwt-bearer",
            "client_assertion": federated_token,
        },
        timeout=5,
    )
    response.raise_for_status()
    return response.json()["access_token"]
```

Replace `<APP_ID>` with the client ID of the Claude API audience app registration. The `client_id` field takes a different value, the managed identity's client ID. The workload identity webhook injects all three environment variables into a labeled pod. Pass the function to the Anthropic Python SDK as `identity_token_provider`.